Early requests at low effort on one side, and a second round of summarization in two sessions on the other, account for the gap between $0.75 USD and $0.81 USD per session. Both figures are from a Claude Sonnet 5 triage agent that Anthropic measured on August 24, 2026, and the higher one belongs to sessions that made no changes. Spending on re-writing the prompt cache differed by under $0.01 USD. The lower figure belongs to the boundary arm, which made its effort switch and tool addition right after the first compaction.